**Q: OpenShell has credential injection, so I figured the openshell-policy quickstart uses it and my agent's third-party API keys are handled. True?**

No. NVIDIA OpenShell's credential injection is not wired up in Anthropic's openshell-policy quickstart. Its README lists credentials among the things the reference does not cover and gives a direct instruction: "Do not put secrets in a sandbox's environment or files."

The one credential a sandbox's workload is meant to hold is the token for its own Claude Managed Agents session, and the agent is able to read that token. What the quickstart governs is network access, capped for each kind of agent by a signed ceiling.